An antiques auctioneer is about to look over five machine-scored lot descriptions that Claude drafted for her catalogue. She asks the developer what exactly she should be looking for.

The grading pilot in the `/claude-api build-eval` workflow, a small batch of graded cases shown in `report.html`, is meant to surface three kinds of mismatch. The first is a case she would have scored differently. The second is something she cares about that goes unmeasured, perhaps noting visible repairs. The third is a penalty for something she doesn't mind, such as period jargon.

A single differently scored case means the rubric, the list of scoring criteria, isn't ready. The developer revises it and shows a fresh batch, repeating until her judgment and the grader's line up. The final version then needs her explicit yes.